Claude Fable 5.2 sits at the top of the Claude Platform lineup as the most capable model, selected with `claude-fable-5-2`. Two situations call for it. One is work that involves demanding reasoning or long-horizon agentic tasks. The other is when evals on Claude Opus 5.6 at higher effort still fall short. An organization that uses zero data retention should check the data retention requirements before choosing Claude Fable 5.2.